**Claude Tag for project tracking**

Claude Tag, which people address as `@Claude` in Slack, can track a project from the project's own channel. It pulls status on request and posts project digests that nobody has to compile by hand. It also follows up on items waiting for approval, including contracts, design reviews and pull requests, and keeps following them until they close. The feature suits anyone who runs a project from a Slack channel and wants the team to see where things stand without having to ask.